Planning ahead does not always catch every gap between a prompt and the real constraints of a job. Some of these gaps, or "unknowns," appear only deep in implementation, and some reveal that the problem calls for an entirely different solution. The author who made this point on July 6, 2026 also reported a personal first: a model for which the limit on work quality was the author's own ability to clarify those unknowns. That model was Claude Fable, and the claim appeared in the claude.com article "A field guide to Claude Fable 5."